**Claude inside Microsoft 365: an overview**

Claude for Microsoft 365 places Claude inside the document. It appears as an add-in in four applications, Word, Excel, PowerPoint and Outlook, and it works on the files and spaces that the person has open. This differs from asking a question in a chat window and pasting the answer back, because Claude operates on the document itself.

The work takes a different shape in each application. In Word, Claude drafts, revises and reformats text in place. It works with comments and tracked changes, and it can pull context from connected sources so that a draft is grounded in real material. In Outlook, Claude triages incoming mail using context from the rest of the person's work. The replies it drafts reflect prior threads, calendar context and recent decisions.

The applications are not isolated from one another. A single conversation can carry context across them. A memo written in Word can serve as the source for a draft reply in Outlook, and an analysis built in Excel can be handed to PowerPoint to become a slide.

Claude in Microsoft 365 should be distinguished from Claude in Cowork, since the two are different tools for different moments. Cowork builds finished deliverables across many sources. The Microsoft 365 add-in serves the file that is already in progress: it refines, debugs and shapes that file, and it carries the file's context into other documents the person is building.